**Q: I'm about to have Claude Cowork pull themes from our customer calls, and I can already hear product asking "says who, and how many?" What should I ask for so the themes hold up?**

Ask for the evidence behind each theme. In your Cowork prompt, include a line such as "For each theme give me the count, the best one-line quote, and which accounts said it." Those three items turn a theme from a label into evidence. Product and marketing can size the theme from how often it came up and which accounts raised it, and the quote lets them hear it in the customer's own words.